The sales export from a chain of bakeries has been uploaded, and the PHP code holds its ID in `$file->id`. What remains is making the data available to the agent at a known location from the start of its work.

Claude Managed Agents does this by mounting the file as a session resource. When creating the session, pass a `resources` array containing `BetaManagedAgentsFileResourceParams::with()`, giving it the file ID and a `mountPath`, the path where the file is placed. The agent and environment must already exist and are referenced by ID.

```php
use Anthropic\Beta\Sessions\BetaManagedAgentsFileResourceParams;

$session = $client->beta->sessions->create(
    agent: $agent->id,
    environmentID: $environment->id,
    asyncTools: ['type' => 'enabled'],
    resources: [
        BetaManagedAgentsFileResourceParams::with(
            fileID: $file->id,
            mountPath: '/data.csv',
        ),
    ],
);
```

The example needs PHP SDK 1.0.0 or later; earlier versions require a `type:` argument on most `::with()` calls.